Route planning for a delivery fleet takes a Java logistics service several minutes. Its developer built a home-made "check job" tool that Claude calls again and again, one request per check. Async tools on the Claude Messages API replace that workaround. The service marks the planning call as running, Claude calls a declared wait tool when it has nothing else to do or say, and the service leaves that wait call unanswered until the plan is done or the wait limit passes.

In the Java SDK, a client with 10 retries guards the loop against a short overload:

```java
AnthropicOkHttpClient.builder().fromEnv().maxRetries(10).build()
```

The wait tool, limited to 600 seconds per wait, is:

```java
ToolUnion.ofWaitTool20261101(WaitTool20261101.builder().maxWaitSeconds(600L).build())
```

For the immediate first answer, call `.status(ToolResultBlockParam.Status.RUNNING)` on `ToolResultBlockParam.builder()`. The finished route goes out later as a second `tool_result` for the same call.